Marisol runs a small bakery supply business and has an idea for an ordering app, but she has never taken software from a rough notion to something working. Her cousin, meanwhile, has an old codebase he wants to keep extending. They ask whether one tool could serve both of them.

Aqua, a plugin listed in the Claude plugin marketplace, covers both starting points. The name AQUA stands for AI-powered Quality & Unified Application Engineering. Its listing describes it as a staged workflow that takes a new project from an idea, or an existing codebase, to shipped features. Marisol would enter with only her idea, and her cousin would enter with code that already exists. The listing at https://claude.com/marketplace/plugins/aqua has an "Add to Claude" link for adding the plugin.